An accountant at a small firm in Texas hears a client describe working on the books through Claude. He asks whether there is something made for people in his profession, or whether he is expected to use the same tool as his client.

There is a distinct option. Intuit Accountant Suite is a plugin that accountants can add in Claude, and it is separate from the Intuit QuickBooks plugin that his client described. Adding one is therefore a different action from adding the other. The Claude changelog of December 7, 2026 attaches two conditions to Intuit Accountant Suite: it is in beta, and that beta is in the US. Since his firm is in the US, he can open Plugins in Claude and add Intuit Accountant Suite from there.